Another owner's `.git/config` can run commands, and a `safe.directory` entry makes git apply it. For that reason Claude is told never to add such an entry while continuing a stopped security scan, with no exception for a one-call workaround. Any mention of `safe.directory` to the user has to carry the phrase "if you trust that owner". The rule is part of `continue-scan.md`, the resumption recipe of the Claude Security plugin for Claude Code.